Two colleagues at a language school are prototyping in-meeting tools. One works in a JavaScript framework, and the other writes a single HTML page by hand. Each asks how to get Zoom's library into the project.

The Zoom Apps SDK loads in two ways. The zoom-apps-sdk skill in the Zoom plugin of Anthropic's knowledge-work-plugins repository recommends npm for frameworks, which suits the first colleague:

```bash
npm install @zoom/appssdk
```

```javascript
import zoomSdk from '@zoom/appssdk';
```

The second colleague, writing vanilla JavaScript, can use the CDN script:

```html
<script src="https://appssdk.zoom.us/sdk.js"></script>
```

The choice affects variable naming. The CDN script defines `window.zoomSdk` globally, so that page must not declare `let zoomSdk`, while the npm import creates a module-scoped variable with no conflict.